**Configured and provisional runs of vendor-ai-review compared**

The vendor-ai-review skill, part of Anthropic's ai-governance-legal plugin in the anthropics/claude-for-legal repository, checks a vendor's AI terms. It can work from a configured practice profile, which records the team's positions, or in provisional mode, which a user without a configured profile selects by saying "provisional".

| | Configured run | Provisional run |
|---|---|---|
| Basis for findings | `## Vendor AI governance` and `## AI policy commitments` in the practice profile | Common vendor-AI risks flagged from first principles, with no playbook |
| Assumptions | The team's own positions | Middle risk appetite, lawyer role, US jurisdiction |
| Tagging | No provisional tag | `[PROVISIONAL]` on the reviewer note and every finding block |
| Added closing message | None about setup | Recommends `/ai-governance-legal:cold-start-interview` for calibrated output |

In a configured run, the skill has Claude start by opening `~/.claude/plugins/config/claude-for-legal/ai-governance-legal/CLAUDE.md` and confirming that the vendor governance positions are filled in. The AI policy commitments are read too, since terms the team signed can't be consistent with a use restriction in its own policy if those terms say something different.

The difference follows from the purpose the skill states for itself. The plugin's cold-start interview captures what the team wants, and vendor-ai-review checks what the team agreed to and flags the gaps. A provisional run has no configured positions to match against.

Provisional mode otherwise runs the review normally. The terms listed in the skill's steps are training on data, confidentiality of inputs, model changes, output IP, liability, incident notification, human review rights, use restrictions and audit rights.